Eligibility for HIPAA readiness and for zero data retention (with restrictions on Covered Models) is tied to a specific endpoint for search results on Claude Platform. A developer checking where those statuses hold for `search_result` blocks, the content type that makes their own text citable by Claude, will find a single entry. It is the Messages API endpoint, `/v1/messages`, used with a `search_results` source.